Proxy variables in Claude Code managed settings (`HTTPS_PROXY`, `HTTP_PROXY` and `NO_PROXY`) reach only the agent process, the Claude Code engine, in Claude Desktop on 3P. They don't affect the app itself, the sandboxed shell where task commands run, or other traffic that bypasses the app proxy. One exception exists in Claude Desktop 20.24353.0 or later: while a proxy is pinned, they also apply to Git fetches and pushes that the app itself makes for local Code sessions. If Git can't reach a host through your proxy, list it in `NO_PROXY`.